**Q: TypeScript MCP server. How do I declare typed output on a tool?**

Add an `outputSchema` of Zod fields next to `inputSchema` in `server.registerTool(...)`, then return the data twice from the handler: as JSON text in `content` and as `structuredContent`. The tool-design reference of the `build-mcp-server` skill (in the `mcp-server-dev` plugin of anthropics/claude-plugins-official) shows the pattern with a `get_weather` tool:

```typescript
server.registerTool("get_weather", {
  description: "Get current weather",
  inputSchema: { city: z.string() },
  outputSchema: { temp: z.number(), conditions: z.string() },
}, async ({ city }) => {
  const data = await fetchWeather(city);
  return {
    content: [{ type: "text", text: JSON.stringify(data) }],  // backward compat
    structuredContent: data,                                    // typed output
  };
});
```

Here the output schema describes a numeric `temp` and a string `conditions`. The `structuredContent` field holds the typed output, and the text block exists for backward compatibility.